**Slack's identifiers compared with prefixed identifiers in `anthropic_beta_claude_tag_slack_workspace`**

Workspaces and channels are identified in two ways in the `anthropic_beta_claude_tag_slack_workspace` data source of the Anthropic Terraform provider (public beta). Slack's own identifiers begin with a capital letter and sit in blocks named `slack`. The other identifiers begin with `slws_` or `slch_`. Several appear under `sources`, the read-only block that names the settings level each setting's value comes from. Every attribute below is a read-only String.

| Attribute | Identifies | Starts with |
|---|---|---|
| `slack.workspace_id` | This workspace, by Slack's identifier | `T`, such as `T0123ABCD` |
| `sources.enabled.slack_workspace.slack_workspace_id` | The workspace | `slws_` |
| `sources.enabled.slack_channel.slack_channel_id` | The channel | `slch_` |
| `sources.enabled.slack_parent_channel.slack_channel_id` | The parent channel | `slch_` |
| `sources.enabled.slack_grid_channel.slack.channel_id` | The channel, by Slack's identifier | `C` or `G`, such as `C0456EFGH` |
| `sources.enabled.slack_grid_channel.slack.workspace_id` | The workspace that channel is in, by Slack's identifier | `T`, such as `T0123ABCD` |

For workspaces, the names are easy to confuse. Despite its name, `slack_workspace_id` under `sources.enabled.slack_workspace` holds a `slws_` value, and Slack's `T` value is in `slack.workspace_id`.

For channels, `slack_channel` and `slack_parent_channel` use the same attribute name, `slack_channel_id`, and the same prefix, but the second one refers to the parent channel. `sources.environment_id.slack_channel` also holds a `slack_channel_id` starting with `slch_`.

The `slack_grid_channel` level differs from both. Under `sources.enabled` and under `sources.environment_id`, it holds a nested `slack` block with Slack's own identifiers for the channel under that other workspace.